**Study notes: four refusal and fallback patterns on Claude Platform, and the job each leaves to the developer**

When a Claude API request is refused, *fallback* hands it to another model. Claude Platform's refusals and fallback examples describe four patterns. One way to remember them is by the work the application has to do in each.

| Pattern | The application's job |
|---|---|
| Retrying a refused request on another model | Do the retry in its own code |
| Streaming with server-side fallback | Present the switch and identify who answered |
| Recovering from a rejected fallback credit retry | Simplify the retry without repeating server tools |
| Retrying refused batch requests | Collect the refusals and submit a second batch |

Three of these deserve a closer look.

In the streaming pattern the server performs the fallback, and the application deals with presentation. It can display text while it streams, place a marker where the other model takes over, and find the model that answered.

The recovery pattern starts from a failure in the fallback itself. A retry can carry a fallback credit token, and the Claude API can reject that token. The application then steps down through simpler retries. One constraint applies throughout: server tools must not be run a second time.

The batch pattern works after the fact. The application searches a batch's results for refused requests, then sends those requests to another model in a second batch.

**Self-check.** A retry's credit token was just rejected. What comes next, and what must be avoided? (Simpler retries, without running server tools twice.) A batch's results include refusals. Where do those requests go? (Into a second batch, for another model.)